The general manager of a restaurant booking product wants to know where her team can gain ground and what could hurt it most. The competitive-brief skill in Anthropic's product-management plugin (anthropics/knowledge-work-plugins) answers with two sections of its brief, each built on four questions.

Opportunities asks where competitor offerings have gaps the team could exploit, what customers are asking for that no one provides well, where competitors are making bets the team disagrees with, and what market shifts could advantage the team's approach.

Threats asks where competitors are investing heavily, what competitive moves could disrupt the team's position, where the team is most vulnerable, and what a "nightmare scenario" competitive move would look like.

The two sections follow Strengths and Weaknesses in the brief. She gets both by running `/competitive-brief` with the rivals or feature area she cares about.